Users of a live meal-planning chat complain that the reply sometimes freezes midway. The developer's watchdog treats any silence as a dead connection and restarts the request.

The silence is normal when a Claude Messages API request includes the advisor tool (beta, header `advisor-tool-2026-03-01`). The executor model streams its text, but the sub-inference run by the stronger advisor model does not stream, so the executor's stream waits for it.

The stream announces the wait. A `server_tool_use` block with `name: "advisor"` means an advisor call is starting, and the pause begins at that block's `content_block_stop` event. The app can switch to a "checking the plan" indicator at that point.

While paused, the stream carries only standard SSE `ping` keepalives, roughly one every 30 seconds. A short advisor call might finish without any ping, so the watchdog should not depend on seeing one.